How does a Go chat application switch on the Claude API's beta compaction feature, whose responses can include a compaction block holding a summary? It builds `anthropic.BetaMessageNewParams` from the Anthropic Go SDK, opts in to the beta, and declares the edit under `ContextManagement.Edits`. Both names carry the same date: the beta string is `compact-2026-01-12`, and the union member is `OfCompact20260112`, set to `&anthropic.BetaCompact20260112EditParam{}`.

```go
resp, err := client.Beta.Messages.New(ctx, anthropic.BetaMessageNewParams{
    Model:     "claude-opus-5-6",
    MaxTokens: 16000,
    Betas:     []anthropic.AnthropicBeta{"compact-2026-01-12"},
    ContextManagement: anthropic.BetaContextManagementConfigParam{
        Edits: []anthropic.BetaContextManagementConfigEditUnionParam{
            {OfCompact20260112: &anthropic.BetaCompact20260112EditParam{}},
        },
    },
    Messages: []anthropic.BetaMessageParam{ /* ... */ },
})
```